The Claude API, Claude Platform on AWS, and Claude Models on Google Cloud (Anthropic managed) share the same level of support for OpenTelemetry tracing in the Anthropic SDK. On each of the three, SDK tracing is available for the Messages API and for Managed Agents, with all Claude models. SDK tracing means that the SDK emits spans in your application, which your own OpenTelemetry exporter then sends to your observability platform.